**Additions in the remove-each-change passes**

The remove-each-change passes of a measured latency-optimization search for a Claude API workload also test additions. Two groups of changes are each added once to the chosen result: those left out of the combinations (sets of changes switched on together), and those that have not yet met the eval. If an addition helps, it joins the result. The check is then repeated once on the new result.